**An AWS organization policy is blocking Anthropic from our bucket. What do we change?**

*Our cloud team rolled out a new org-wide policy yesterday, and nothing has landed under `slab/` since. The IAM roles and KMS key weren't touched. This is our Enterprise Frontier Safeguards bucket.*

Change the policy itself. When an AWS organization policy keeps Anthropic out of a customer-owned Amazon S3 bucket used with Enterprise Frontier Safeguards (EFS, in beta), the fix is to add Anthropic's AWS account to that policy. How you restore a bucket depends on what changed, and in your case that's the policy. Since writes have been failing for more than about an hour, also tell your Anthropic account team at once, and again when the bucket works.